**Q: Product descriptions coming back as JSON that stops mid-string. Schema is set in `output_config.format`. Why?**

Look at `stop_reason` on the response. Structured outputs in the Claude API give you valid, parseable JSON when a response finishes normally, and yours probably didn't. If `stop_reason` is `"max_tokens"`, Claude hit the token limit and the output may be incomplete. The fix is to increase `max_tokens` and send the request again.

While you are adding that check, handle `"refusal"` too. That value means Claude declined for safety reasons, and the output may not match your schema at all. In both cases, code that goes straight to a JSON parser can fail, so branch on the stop reason first.